**Does an MCP extension proposal need working code before anyone reviews it, or can it be just a design document?**

It needs working code. In the Model Context Protocol (MCP), a proposal on the Extensions Track is governed by SEP-2133 (Extensions), which requires at least one reference implementation in an official SDK prior to review. A design document alone does not meet that requirement.

SEP-2640, the Skills Extension, is an example of this kind of proposal. It was created on 2026-04-23, its type is Extensions Track, and its status is Final. It defines how Agent Skills (directories of files with at least a `SKILL.md`) are served over MCP, and it listed implementations in the Python, C# and Go SDKs. As a Final SEP it is a historical record, and the current MCP specification holds the authoritative requirements.